Anthropic's changelog announcement of Claude Opus 5.6 and Claude Sonnet 5.6 included a dated notice for Enterprise customers. It stated that on January 5, Enterprise access and defaults would update based on an organization's current settings. The update was conditional: it would apply unless an owner opted out first. At announcement, both models were off by default on Enterprise.